**Effort adjusts the amount of thinking**

Effort is the setting to change when a Claude API agent with adaptive thinking (`"type": "adaptive"` in the `thinking` parameter) should think more or less. Its effect can be checked with numbers. Run the agent's questions, record the output tokens and thinking tokens for each turn, change effort, and run them again. The counts to compare are `usage.output_tokens` and `usage.output_tokens_details.thinking_tokens`, summed over the requests made in a turn.